Conference attendees scan a badge code to ask an event guide about sessions. Questions come in bursts between talks, and the first person in each burst waits noticeably longer than everyone after.

Cache pre-warming on the Claude Messages API addresses that first wait. The application sends a request with `max_tokens: 0` at startup or on a schedule. The API writes the prompt cache at the `cache_control` breakpoint and returns without generating anything. Real questions should go out after that request completes. The breakpoint sits on the last block shared with real requests, here the system prompt holding the schedule, and not on the placeholder user message.

One call at startup will not cover the day, because the cache's TTL (its lifetime) still applies. With the default 5-minute cache, a new pre-warm is needed at least every 5 minutes. For longer gaps between requests, the 1-hour cache duration is the alternative.